**Q: I expected to point Claude Code at my mod's JavaScript from `plugin.json`. Where does the entry point get declared?**

It goes in `hooks/hooks.json`, a different file from the `.claude-plugin/plugin.json` manifest. That file holds a `modules` array naming the entry point. For a mod called `gallery` whose code is saved as `gallery/hooks/register.js`, the contents of `gallery/hooks/hooks.json` are:

```json
{
  "modules": ["./register.js"]
}
```

In this layout both files sit together in the `hooks` directory, and the array lists the script as `./register.js`. The module named there is the one that exports `register(on)`, the function where a Claude Code mod attaches its event handlers.